No sign-in code can build its authorization URL until it has something to put in the `client_id` parameter. For Sign in with Claude (a Beta Service of Claude Platform), that value comes from setting up the sign-in app first. Once the OAuth app is registered, platform.claude.com shows an identifier in the style of `clid_01ABcDeFgHiJkLmNoPqRsTuV`, and the developer copies it from there. This identifier is the app's client ID.